**Q: Is my Claude profile visible to everyone by default? Where's the toggle?**

A Claude profile (in beta on Ultra plans) starts private unless you choose to make it public. If public profiles are available for your account, click your initials or name in the lower left corner, click "Profile," select "Private" or "Public," then turn Public profile on or off. Members of a Team or Enterprise organization who don't see "Private" or "Public" should click the globe icon first, or switch to their personal account. Going public requires a Pro, Max, or Ultra plan and isn't available in all regions, and without one of those plans your profile may not have the option.